Anthropic's library of prompt injection attacks is a growing collection that it trains Claude against. Prompt injections are hidden instructions meant to redirect an AI agent. The attacks come from Anthropic's internal automated attackers, external red-teamers and real-world monitoring. When a new attack succeeds against a current model, it joins the library and informs the training of future models and deployed safeguards. In its August 2026 Claude in Chrome announcement, Anthropic said Claude had become substantially more resistant to these attacks since November 2025, when it first wrote about its prompt injection defenses for browser use.